**Top-level `decision` pattern in Claude Code hooks**

The top-level `decision` pattern is a way for a Claude Code hook to block through its JSON output, using `decision: "block"` together with a `reason`. These events use it: `UserPromptSubmit`, `UserPromptExpansion`, `PostToolUse`, `PostToolUseFailure`, `PostToolBatch`, `Stop`, `SubagentStop`, `ConfigChange`, and `PreCompact`.

```json
{
  "decision": "block",
  "reason": "Test suite must pass before proceeding"
}
```